An accountant named Ruth opens Claude Desktop on her work laptop for the first time. She has a Google account, has never used a terminal, and worries that she'll have to paste in a key or run a command.

Her firm connects Claude Desktop on 3P (the desktop app configured for third-party inference) to Claude Models on Google Cloud (Anthropic managed), the Claude API operated by Anthropic and billed through Google Cloud, and it uses in-app Google sign-in. Ruth clicks **Sign in with Google Cloud** in Claude Desktop and signs in through her browser. Claude Desktop then stores her Google token on her device, as it does for each user.

The sign-in relies on an OAuth client, the registration that identifies the app to Google, which the firm's administrator created in the Google Cloud project. The method needs Claude Desktop 19.28495.1 or later on every device.